`match` and `target` are two nested objects on a federation rule in the example response of the Claude API's beta Archive Federation Rule endpoint. The `match` object holds `audience`, `claims`, `condition` and `subject_prefix`. The `target` object holds `type`, `service_account_id` and `service_account_name`:

```json
"target": {
  "service_account_id": "svac_01SDCCSbTxrXDpWc1phhtcfK",
  "type": "service_account",
  "service_account_name": "service_account_name"
}
```

A federation rule evaluates the match conditions and mints an OAuth access token for the resolved target.